**The right tools for every teammate**

"The right tools for every teammate" is one of the five checks that Claude Academy's course "Building Effective Human-Agent Teams" sets for a team before AI agents join its work. The word "teammate" covers agents too, so the team asks whether each person and each agent has the tools that the job requires. An agent left without access does thin work, guesses, or makes mistakes.